**A credential that got archived no longer shows up when I list my vault's credentials on the Claude API. I assumed the list returned everything. Did it get dropped?**

Its absence is what the default settings produce. The beta List Credentials endpoint, `GET /v1/vaults/{vault_id}/credentials`, leaves archived credentials out unless you ask for them. The switch is an optional boolean query parameter called `include_archived`, and it defaults to `false`. Set it to `true` and archived credentials are included in the results:

```bash
curl "https://api.anthropic.com/v1/vaults/$VAULT_ID/credentials?include_archived=true" \
    -H 'anthropic-version: 2026-10-21' \
    -H 'anthropic-beta: managed-agents-2026-04-01' \
    -H "Authorization: Bearer $ANTHROPIC_API_KEY"
```

Any request that omits `include_archived` behaves as if you had passed `false`.